To decide which skills the main agent can use in the TypeScript Agent SDK, either list them by exact name or turn on everything that was discovered with `'all'`. Both forms are values of the `skills` option. Wildcard patterns are not a way to select skills: on Agent SDK v0.3.221 or later, a wildcard-form or malformed name makes the SDK raise an error without starting the Claude Code process. One interaction needs care, which is that a call passing a `tools` list should have `'Skill'` among its entries.

```typescript
import { query } from "@anthropic-ai/claude-agent-sdk";

const result = query({
  prompt: "Prepare the changelog",
  options: { skills: "all" },
});
```